Two version checks come before a Claude Managed Agents project lets its agent work while tool calls are pending. The component that serves those calls, if it is `EnvironmentWorker` or the session tool runner, has to be updated first. The SDK or `ant` CLI should be on its latest release as well, because earlier releases have no field for the feature. With both current, the project can create sessions with `async_tools`.